**A ranked tour of business functions in the 2026 State of AI Agents Report**

Respondents to the 2026 State of AI Agents Report, published on claude.com, were asked in which functional areas they expected AI agents to have the biggest impact at their organization over the next 12 months. Ranked by total share of respondents, the answers were:

1. Software development, 57%
2. Customer service, 55%
3. Marketing and sales, 46%
4. Supply chain, logistics and operations, 44%
5. Finance and accounting, 41%
6. HR and recruiting, 39%
7. Education and training, 36%
8. Legal and compliance, 20%

The top entry hides a divide by company size. Software development was named by 61% of enterprises and 60% of mid-market companies, but by only 41% of startups and small and medium-sized businesses.

For the first four functions, the report gives a shared explanation. Each involves high-volume repetitive work, requires fast iteration cycles, and has clear performance metrics that make return on investment measurable, and the report says these traits make them ideal proving grounds for agents. Because their expected impact fell within a narrow band, from 44% to 57%, the report saw multiple viable entry points rather than a single dominant use case.

The report also looks past the speeding up of existing work. It predicts that as organizations mature their agent deployments, efficiency gains will open up efforts that were not economically viable before, including comprehensive competitive analysis, continuous documentation and proactive customer outreach. In its forecast, the organizations that capture the most value in 2026 will be pursuing opportunities that exist only because efficiency gains compound.